**Knowing why another machine was requested**

Sofia operates self-hosted runners for Claude Code. Her orchestrator's spawn-runner hook fires more often than she expected, and she has been lining up timestamps across logs to guess whether a runner disappeared or a session came back.

The hook's environment can tell her. Claude Code 2.1.318 (November 4, 2026) added `CLAUDE_RUNNER_SPAWN_REASON` to the spawn-runner hook environment of the self-hosted runner's orchestrator. It says why Anthropic sent the request, with values such as `runner_lost` or `resumed`. Those two are examples, so her script should accept other values too.

The variable is unset when Anthropic sent no reason, and the hook has to cope with that:

```bash
echo "spawn reason: ${CLAUDE_RUNNER_SPAWN_REASON:-none sent}"
```

With this line in the hook, each request gets logged with its reason, or with Sofia's own placeholder text when there is none.